An engineering manager named Tomás is comparing two tool sets that his team built for a language model to query their issue tracker. One covers far more operations than the other, and he assumes the larger one is better.

Anthropic's MCP Server Evaluation Guide, in the mcp-builder skill of the anthropics/skills repository, uses a different yardstick. It says the quality of an MCP server, which supplies tools to an LLM, is not measured by how well or comprehensively it implements those tools. The measure is how well the implementations enable LLMs to answer realistic and difficult questions when they have no other context and access only to the MCP server. The guide names three parts of an implementation that matter here: input/output schemas, docstrings/descriptions, and functionality. By that standard, Tomás should pose difficult questions through each server and see which lets the LLM answer them.